`client.beta().organization().claude_tag().bundles().domains()` is the Anthropic Rust SDK's beta sub-resource for the domains of a Claude Tag bundle. Its `create(DomainCreateParams)` method sends `POST /v1/organizations/claude_tag/bundles/{bundle_id}/domains`, and awaiting it returns a `BetaClaudeTagBundleDomain`. Its `list(DomainListParams)` method sends `GET` to the same path and returns `Page<BetaClaudeTagBundleDomain>`. Neither request has a domain ID in its path.

```rust
// params is a DomainCreateParams
// awaiting returns BetaClaudeTagBundleDomain
client.beta().organization().claude_tag().bundles().domains().create(params).await
```